A grant-writing aide asks several questions in a row about one funder's guidelines, and its author wants each call checked against the call just before it. An early attempt saved only the first response's ID and compared everything with that.

Cache diagnostics on the Claude API is meant to be chained: carry the latest response `id` forward as `previous_message_id`. Starting with `None` sends the `null` that opts in on the first turn. In the Python SDK:

```python
client = anthropic.Anthropic()
SYSTEM = "Answer from these guidelines. <document>...</document>"
messages = []
prev_id = None

for question in ["Who is eligible?", "What is the deadline?"]:
    messages.append({"role": "user", "content": question})
    response = client.beta.messages.create(
        model="claude-opus-5-6",
        max_tokens=1024,
        cache_control={"type": "ephemeral"},
        system=SYSTEM,
        messages=messages,
        diagnostics={"previous_message_id": prev_id},
    )
    messages.append({"role": "assistant", "content": response.content})
    prev_id = response.id
```

`SYSTEM` stays constant, the history only grows, and `diagnostics` goes out on every turn.